An independent advisor wants to click through to the systems behind his briefing, but sees no link on the lines that cite those systems. He asks where they went.

The `/pre-meeting` skill of the Claude for Financial Advisors plugin gives them a single home. Each link that a read returned under `sources:` goes whole beside that system's name in the **Sources and as-of** line of the Data Note, the prep doc's provenance block, whatever the read's status. The link is never repeated on a line that cites the system, including the held-away alts line, and never appears in a list of links of its own.

Entries from the research platform are the exception. Their links stay where the research read put them: an article's title is linked to its `source_url`, and a chart's "View the chart" link sits beside the point it supports.